**Q: We used the older Claude in Slack app before Claude Tag. I've been holding off on connecting another Slack workspace because I assumed it would replace the one we already have. Is that what happens?**

It doesn't replace anything. For an organization that used the earlier Claude in Slack app, pairing a new Slack workspace with Claude Tag adds it alongside the existing workspace, not in place of it. One Claude organization can have multiple Slack workspaces connected. To add the new one, click **Connect new** under **Connected workspaces** in **Claude's access > Channels > Slack**. You need to be an Owner in your Claude organization and a Workspace Admin (or Grid Org Admin) in the workspace you're adding.